**My dataset has fewer than 50,000 peaks. Am I right that `analyze_scatac` from the bio-research plugin's PeakVI reference will skip peak selection for me?**

Yes, with the default `n_top_peaks=50000`. In the scvi-tools skill of Anthropic's bio-research plugin, the pipeline keeps the `n_top_peaks` most accessible peaks only when `adata.n_vars > n_top_peaks`. The earlier preprocessing still happens, so some peaks can be dropped anyway. It computes QC metrics, keeps cells whose `n_genes_by_counts` (peaks per cell, in ATAC data) exceeds 500, removes peaks seen in fewer than 10 cells, and binarizes the matrix:

```python
sc.pp.calculate_qc_metrics(adata, inplace=True)
adata = adata[adata.obs['n_genes_by_counts'] > 500].copy()
sc.pp.filter_genes(adata, min_cells=10)
adata.X = (adata.X > 0).astype(np.float32)
```